The binder-gauntlet skill in Anthropic's anthropics/life-sciences repository separates cheap checks on designed binders, run every round, from expensive ones, which it reserves for leads before the final pick. Four checks fall in the expensive group, each with its label from Part A, the binding-validation gauntlet: the full paralog/ortholog/decoy panel (A6), binding-dead mutants (A7), full-length-target refolds (A9) and any MD (A10).